# Worked Example: A Custom Layout with the Zoom UI Toolkit

Suppose a developer wants a web page with the video area in one place, the control bar beneath it, and chat and the participants list in a sidebar. The Zoom Video SDK UI Toolkit, Zoom's set of pre-built video components, supports this, according to the pre-built video UI guide in the Zoom plugin (a partner-built plugin in Anthropic's knowledge-work-plugins repository).

The developer starts by deciding which features to enable. Chat brings in-session messages with emoji; the participants list gives the host controls like muting or removing someone; settings offers device management, quality statistics and theme selection. Emoji reactions and a raised hand are also part of the toolkit. Features are toggled in `featuresOptions`, whose keys in the guide are `preview`, `video`, `audio`, `share`, `chat`, `users`, `settings`, `virtualBackground`, `recording`, `caption` and `theme`. This developer has no paid plan, so `recording` and `caption`, which need one, stay off.

```javascript
const config = {
  // ... other config
  featuresOptions: {
    preview: { enable: true },   // Pre-join device check
    video: { enable: true },
    audio: { enable: true },
    chat: { enable: true },
    users: { enable: true },
    settings: { enable: true },
    recording: { enable: false },
    caption: { enable: false }
  }
};
```

Composite Mode would produce the complete interface from `joinSession` alone. A sidebar calls for Component Mode, which adds a call for each piece:

```javascript
uitoolkit.joinSession(container, config);
uitoolkit.showControlsComponent(controlsContainer);
uitoolkit.showChatComponent(chatContainer);
uitoolkit.showUsersComponent(usersContainer);
```

If the page must also react when someone joins, the developer can go below the toolkit. `uitoolkit.getClient()` hands back the raw Video SDK client, and `uitoolkit.on('user-added', (payload) => {...})` subscribes to one of the 80+ raw SDK events the guide mentions.